**Q: I'm new to the Zoom Meeting SDK and video is giving me trouble. One tester gets a black screen, another's camera never starts, and a third says the picture looks awful. Is this all one bug?**

More likely it is three separate problems. The Meeting SDK troubleshooting guide in the partner-built Zoom plugin for Claude gives each symptom its own possible cause. A black screen points to denied permission, and the fix is to request camera permission. Video that doesn't start suggests that the camera is already in use, so that tester should close other camera apps. Poor quality points to low bandwidth, so check the network. For web apps, the same guide describes another kind of black screen, in which the Zoom UI is rendered but hidden behind your own app's layout.